**Three edge cases in the enterprise-search plugin's search skill**

Anthropic's enterprise-search plugin, published in the anthropics/knowledge-work-plugins GitHub repository, includes a skill named `search`. It instructs Claude to search every tool a user has connected over MCP, such as chat, email and cloud storage, with one query. The skill calls these tools sources. It also prescribes a response for three situations in which a search cannot simply proceed to an answer: an ambiguous query, a search with no results, and partial results because some sources failed.

Ambiguity is handled before any search runs. When a query could mean several things, Claude is told to ask one clarifying question first. The skill's example numbers the possible readings and ends with an open option:

```
"API redesign" could refer to a few things. Are you looking for:
1. The REST API v2 redesign (Project Aurora)
2. The internal SDK API changes
3. Something else?
```

An empty search is handled afterward. Claude is told to repeat the query, list the sources it searched, and propose three next moves: broader terms (the example is "database" instead of "PostgreSQL migration"), a different time range, or checking whether the relevant source is connected.

Partial failure is the third case. When some sources cannot be reached, Claude is to show what the working sources returned and append a note:

```
[Results from successful sources]

Note: I couldn't reach [failed source(s)] during this search.
Results above are from [successful sources] only.
```

The note has two parts. It names the sources that were unreachable, and it states that the results come only from the ones that succeeded.